**Q: A diff popped up when Claude wanted to edit my file, and I tweaked it. I should save it with Cmd+S, then close the tab, yes?**

Do neither. The Claude Code VS Code extension opens that diff when Claude asks permission to edit a text file, as it does in the Manual permission mode. Your decision belongs in the chat panel: click **Yes** to apply the edit with your adjustments, or **No** to reject it.

Until you click one of those, leave the diff open and unsaved. Saving the diff can accept the edit by accident. Closing it might lose your adjustments or reject the edit.